**Q: We have a Go service and a Java service, both already on the core Anthropic SDK. Surely that one dependency covers Claude Models on Google Cloud (Google managed) too?**

In both languages you need a second, Vertex-specific piece next to the core SDK. For Go, fetch both paths:

```bash
go get github.com/anthropics/anthropic-sdk-go/v2
go get github.com/anthropics/anthropic-sdk-go/v2/vertex
```

For Java, declare two artifacts at version 3.27.0. In Gradle:

```kotlin
implementation("com.anthropic:anthropic-java:3.27.0")
implementation("com.anthropic:anthropic-java-vertex:3.27.0")
```

Maven works as well: add two dependencies with group ID `com.anthropic`, artifact IDs `anthropic-java` and `anthropic-java-vertex`, and version `3.27.0`. The Go code then uses `vertex.WithGoogleAuth()`, and the Java code uses `VertexBackend`.